Organization Admin is the Claude Platform role required to set up customer-managed encryption keys (CMEK) with AWS KMS; on Claude Enterprise, the equivalent requirement is Owner or Primary Owner. The AWS side has its own demands: permission to create keys (`kms:CreateKey`) and to set their policies (`kms:PutKeyPolicy`). Where access to AWS KMS is limited by IP address, Anthropic's outbound IP addresses have to be allowed.